# Briefing: data sources and entry points for content-strategy

**Subject.** The content-strategy skill, part of Anthropic's Small Business plugin in the anthropics/knowledge-work-plugins repository on GitHub, builds a 30-day content brief from sales data. Its main workflow pulls that data from QuickBooks, PayPal or Square.

**Additional sources.** Two more sources are mapped in the skill's file `reference/v2_sources.md`. Shopify supplies per-SKU velocity, variant performance and product images, and those images flow straight into asset generation downstream. Stripe supplies subscription and recurring revenue, where that is relevant to the business.

**Tools outside the list.** The skill calls its named connectors "the tested paths, not a wall." An owner may want the flow to use a tool that is not connected or not listed, and in that case Claude is told to offer `build-connector`. The order of work there is fixed: `build-connector` checks the connector directory first and otherwise connects through Zapier. It never hand-builds against a raw API. After the connection exists, the new tool joins content-strategy like any other optional connector and is subject to the same approval gates.

**Direct requests.** An owner does not have to arrive through some other skill. If the owner asks for a sales brief, the instruction to Claude is to run content-strategy and return the brief, without routing the owner anywhere else.